Your Anthropic account team handles requests for access to self-hosted Claude Managed Agents, the version in which your own server runs tasks such as relaying Git traffic for agent sessions. Contact the team to ask for access. Members of a Claude Console organization that already has access can sign in at https://platform.claude.com and switch to that organization.